`joinSession(joinConfig)` is how a React Native app using the Zoom Video SDK joins a session, according to the video-sdk skill in the partner-built Zoom plugin for Claude. The skill's lifecycle workflow page says to join using a JWT token signed by the backend. In its recommended sequence, the call follows listener registration and precedes helper operations:

```text
  -> addListener(EventType...)
  -> joinSession(joinConfig)
  -> helper operations
```